An export job that pulls cloud Cowork or Claude Tag sessions for a Claude Enterprise organization has two limits to plan around, not one. Its calls draw on the rate limit shared across the Compliance API, and they draw as well on a separate request budget specific to the remote session endpoints. That applies equally to listing sessions and to fetching a transcript. To be authorized for either call, the job's Compliance Access Key must hold the `read:compliance_user_data` scope.